**Q: Our design for a macOS client has a relay server whose only job is holding the Claude API key. Is there a way to drop that server?**

Yes, with App Attest. It's an authentication method for iOS and macOS apps that call the Claude API directly from the user's device. Each installation proves through Apple's App Attest service that it's a genuine build of your registered app, and Anthropic issues it a short-lived access token. You ship no API key and operate no proxy, and usage is billed to your workspace.

Check two limits first. App Attest is available only for requests sent to the Claude API at `api.anthropic.com`. Apps also use it through the Claude for Foundation Models Swift package, which is in beta and requires the OS 27 betas.